`tool_use` is the stop reason at which a Claude API application should run tools, and that advice holds on Claude Mythos Preview and models numbered 5.5 or lower. The strict tool use warning about when to run tool calls applies to all models too. Strict tool use means tools set to `strict: true`. The other guidance on strict calls that are missing, cut off or don't match describes only models later than Claude 5.5.